Platform support for cache diagnostics covers the Claude API and Claude Models on Google Cloud (Anthropic managed), with stable status on both. On these platforms you can pass the `id` of a previous response so the API compares two consecutive requests and reports where the prompt prefix diverged, which helps explain an unexpected prompt cache miss.